**Q: If the TRES validation skill hits a Bitcoin wallet or a DeFi position it can't identify, I'd guess the whole run fails?**

A: It shouldn't. The `tres-asset-balance-validation` skill in the TRES Finance plugin for Claude Code has explicit handling for both cases. Non-EVM wallets, such as Bitcoin, Tezos or Tron, are skipped and listed in the report's "Skipped wallets" section, since only EVM-compatible wallets are supported (a DeBank limitation). When a DeFi position's ID cannot be extracted, the skill tells Claude to skip that position rather than crash. A third rule covers odd results: if an empty token list comes back for a wallet that is not empty, Claude is told to flag the wallet as suspicious.